**Q: What limits session length for the anthropics/commerce-agents Messages API runtimes on Claude 5.5 models?**

The model's context window is the limit. On the 5.5 models, such as `claude-sonnet-5-5` and `claude-opus-5-5`, the Messages API runtimes keep the stored conversation append-only and never trim it, so a session runs on the context window. When a turn reaches that window, it ends with a notice to start a new conversation, and the API refuses a longer one. For sessions that run long, the repository's deployment guide points to the config field `clear_tool_results_above_tokens`, which turns on the API's server-side context editing and is off by default.